**Troubleshooting html-plan blocks**

The html-plan plugin packs a plan into one HTML file. The problems below come up either at that pack step or when someone reads the page, and each fix follows the plugin's blocks reference.

**A block ends early and pack reports an error.** The block's text is probably not wrapped. Put it in `<script type="text/plain">…</script>` as the block's first child. Inside that element `<`, `>` and generics are safe; outside it, the first stray `<` cuts the block short.

**Pack refuses a `doc-machine`.** This element draws a lifecycle as states and arrows, and pack rejects two faults: a state that cannot be reached, and a dead end that is not marked `final`. Add an arrow into the unreachable state, and either mark the dead end as in `state sent      final   # Moved to Sent.` or give it a way out. Keep the machine to 8 states.

**A `+` or `-` was placed on a state line.** In a `doc-machine` those marks work on arrows only. Use `+` for an arrow that hangs on a decision, and mark nothing when the entire machine is new.

**Arrow labels overlap.** Without a grid the layout is automatic, and labels collide once arrows cross. Place the states yourself, as in ASCII art, with the main path on the top row and the ways out beneath it:

```
| scheduled | sending | sent |
| cancelled | failed | . |
```

**A mockup is hard to read on a phone.** Reduce the `doc-mock` to the smallest region that makes the point, whether one card, one menu or one row, at `w` ≤ 480 with `frame="none"`. A full window is only an overview; add `thumbnail` when one is intended.